**Git Bash installed on Windows but not in PATH**

A Windows machine can have Git Bash installed without having it in PATH. To point Claude Code at it, put the path to `bash.exe` in `CLAUDE_CODE_GIT_BASH_PATH`, which applies on Windows only. When the value seems to have no effect, run `claude --debug` and look for a warning. In v2.1.219 and later, a nonexistent path, or a filename other than `bash.exe`, `sh.exe`, `bash` or `sh`, makes Claude Code disregard the variable and fall back to auto-detection. In Windows CMD, with a placeholder path:

```batch
set CLAUDE_CODE_GIT_BASH_PATH=C:\path\to\bash.exe
claude
```